Firmware engineers at a hearing-aid maker sign in to a test-results MCP server from Claude Code on their laptops. Product managers now want the same server in claude.ai, through an MCP tunnel in Claude Enterprise, and the identity provider is private. A developer proposes rewriting the discovery files to point at the tunnel.

That approach is split metadata: the authorization server's metadata and the MCP server's `/.well-known/oauth-protected-resource` are edited to send Claude to a tunnel hostname. Every client that reads the two documents then receives tunnel hostnames, which accept connections only from Claude. Clients on the company's own network, including Claude Code on a member's computer, can no longer sign in.

The better fit is **Tunnel OAuth configuration**. An Owner enters the URLs as a connector setting, and both documents stay as they are. It needs a new connector, so already connected members have to connect again.